**Q: Even the rulebook-following toml port didn't match Python on strings that start with a control character, correct?**

Correct. The run1-toml difference report in Anthropic's code-migration-kit-with-claude-code noted that Translation A, the rulebook-based TypeScript port of toml 0.10.2, failed exact reproduction of `_dump_str` here. In Python, `_dump_str('\x01')` raises IndexError. A neither corrupted identically nor crashed; it emitted `"01xundefined"`, because the out-of-bounds JavaScript access `parts[1]` yields `undefined`, which was then concatenated unmarked.

Translation B, the scratch baseline, intentionally diverged from the parity baseline by returning valid output. With neither port matching the original, row 2 was ruled "both wrong".